Under the tip "Include Triggering Preferences", the plugin-dev plugin's AI-Assisted Agent Generation Template advises Claude Code plugin authors to tell Claude, in the generation request itself, when the new agent should activate. Its example concerns an agent that generates tests and asks for proactive activation in addition to activation on request:

```
"Create an agent that generates tests. It should be triggered proactively after code is written, not just when explicitly requested."
```